# Information Barrier policies and roles compared in the Zoom Accounts API

In the Zoom Accounts API, as inventoried by the rest-api skill of the Zoom plugin in Anthropic's knowledge-work-plugins repository, Information Barrier policies and roles are managed through the same five actions. Each has a collection path, used to list and create, and an item path containing an ID, used to read, update and delete one object. The names in parentheses below are operation IDs, the labels that identify individual operations.

| Action | Information Barrier policy | Role |
|---|---|---|
| List | `GET /information_barriers/policies` (`InformationBarriersList`) | `GET /roles` (`roles`) |
| Create | `POST /information_barriers/policies` (`InformationBarriersCreate`) | `POST /roles` (`createRole`) |
| Read one | `GET /information_barriers/policies/{policyId}` (`InformationBarriersGet`) | `GET /roles/{roleId}` (`getRoleInformation`) |
| Update | `PATCH /information_barriers/policies/{policyId}` (`InformationBarriersUpdate`) | `PATCH /roles/{roleId}` (`updateRole`) |
| Delete | `DELETE /information_barriers/policies/{policyId}` (`InformationBarriersDelete`) | `DELETE /roles/{roleId}` (`deleteRole`) |

The HTTP methods match row by row. Listing and creating share the collection path and differ only in `GET` versus `POST`, while updates use `PATCH` on the item path for both resources. A policy is addressed by `policyId` and a role by `roleId`.

The naming of operation IDs is where the two resources differ. Every policy operation begins with the capitalized prefix `InformationBarriers` and ends in a verb: List, Create, Get, Update or Delete. The five role operations shown here start in lowercase. Four of them put the verb first (`createRole`, `getRoleInformation`, `updateRole`, `deleteRole`), and the listing operation has no verb at all, being named `roles`.

For policies, these five actions are the whole Information Barriers group. The Roles group has further operations that deal with role members.